`sources` is a field of `BetaClaudeTagSlackChannel`, the object returned by Set Up Slack Channel (`POST /v1/organizations/claude_tag/slack_channels`) in the beta Claude Tag API. For each channel setting, it reports the settings level that supplied the value, such as the channel itself, a Slack workspace or the organization's Slack defaults. The entries `enabled`, `environment_id`, `guest_policy`, `model` and `reply_mode` each hold one `BetaClaudeTagSettingSource` object or null. The entry for `instructions` is shaped differently and holds an array.